**Q: We're a strategy team sizing up Claude. Which Claude products do Bain's teams actually use, and for what?**

Bain & Company's teams work with five: Claude.ai, Claude Cowork, Claude Code, Claude for Excel, and Claude for Microsoft 365. According to the August 25, 2026 announcement of Bain's partnership with Anthropic, the teams use these to build and test complex models, conduct research, pressure-test inputs and assumptions, and explore multiple business scenarios. Bain made Claude available to all 19,000 employees as part of its suite of AI platforms and tools, for client work as well as internal operations.